Every quarter, platform administrator Henrik copies his company's access credentials into a spreadsheet by hand. He wants a Python job that enumerates them, inspects individual ones and edits some, and he assumed the same job could also mint new ones and erase old ones.

The beta resource `client.beta.organization.api_keys` in the Anthropic Python SDK handles the organization's API keys with three methods:

```python
keys = client.beta.organization.api_keys.list(**params)
key = client.beta.organization.api_keys.retrieve(api_key_id)
key = client.beta.organization.api_keys.update(api_key_id, **params)
```

`list` calls GET /v1/organizations/api_keys and returns `SyncPage[BetaAPIKey]`. `retrieve` calls GET /v1/organizations/api_keys/{api_key_id}, and `update` sends a POST to that same path; both return a `BetaAPIKey`. The second half of Henrik's plan does not fit this resource, which has neither a create method nor a delete method. His job can read and update keys that already exist.